**Q: I want my tool to hand a document back to Claude, and I've also seen search results mentioned as a kind of content block. Does the TypeScript SDK handle those, and since when?**

It handles both, and they were added separately. The Anthropic TypeScript SDK added support for Search Result Content Blocks in version 0.56.0, released on 2025-07-03. Support for documents in tool results, which is the feature for returning a document from your tool, was added in version 0.62.0 on 2025-09-10.

Having Search Result Content Blocks in your install does not mean you have the document feature, since versions 0.56.0 through 0.61.0 predate it. For your tool, the release that matters is 0.62.0.